**Which values each step needs in a programmatic MCP tunnel install**

Writing the proxy config requires the tunnel's domain, and starting the containers requires the tunnel's token. In a Docker Compose deployment of MCP tunnels on Claude Platform (research preview) that uses programmatic access, both values come from files on the host. Run `export TUNNEL_DOMAIN=$(sudo cat data/tunnel-domain)` ahead of creating `config/mcp-proxy.yaml`. Later, run `export TUNNEL_TOKEN=$(sudo cat data/tunnel-token)` and then `docker compose up -d`. The setup component, which provisions the tunnel, is what writes `data/tunnel-domain` and `data/tunnel-token`.